A developer on a recruiting platform likes everything scripted and hopes to provision a Google Cloud Storage bucket for Claude's safety data without opening a web page.

Customer-owned storage in Enterprise Frontier Safeguards (EFS, in beta) keeps a workspace's Sealed Safety Data in the customer's bucket, and it offers two routes. In the Claude Console, the steps are to download a Terraform file, apply it, and test the result. With the Admin API, the order is:

1. Register the bucket through the API.
2. Download the Terraform file from the Claude Console.
3. Apply the file.
4. Activate the bucket through the API.

So one Console visit remains on the API route. Registration in the Python SDK, using an `org:admin` access token in `ANTHROPIC_AUTH_TOKEN` with `ANTHROPIC_API_KEY` unset, creates Anthropic's record of the bucket and nothing in Google Cloud:

```python
import anthropic

client = anthropic.Anthropic()

storage = client.beta.organization.external_storage.create(
    display_name="Claude retention",
    provider_config={
        "type": "gcp",
        "project_number": "123456789012",
        "bucket_name": "acme-claude-retention",
        "region": "us-east5",
    },
)
```